**Incident review: the deploy job that stopped authenticating**

*Background.* A team's deploy job in GitHub Actions called the Claude API using Workload Identity Federation (WIF). Its federation rule, which decides which workflow runs may exchange a GitHub OIDC token for an Anthropic access token, matched this prefix:

```json
"subject_prefix": "repo:your-org/your-repo:ref:refs/heads/main"
```

*Change.* An engineer put the job behind a GitHub environment named `production`.

*Effect.* The next run failed with a `401` `authentication_error` and the text `Authentication failed`. That message is fixed and reads identically for every failed check, so the job log could not say which one had rejected the token.

*Diagnosis.* The team opened the authentication history page in the Claude Console (`platform.claude.com/keys/workload-identity?tab=history`), where an attempt's entry usually states the deny reason. The entry read `match_subject_prefix`. Environment-gated deployments carry a `sub` claim of the form `repo:<owner>/<repo>:environment:<name>`, so the token's subject now ended in `environment:production` and no longer began with the rule's prefix. This class of mismatch, caused by the end of `sub` taking a `ref:...`, `environment:...` or `pull_request` form depending on the event, is the most common GitHub Actions-side cause of a denied exchange.

*Fix.* The rule was changed to the pattern intended for deploy jobs:

```json
"subject_prefix": "repo:your-org/your-repo:environment:production"
```

The team also configured required reviewers on the `production` environment in GitHub, which is the gate meant to accompany an environment-pinned rule.

*Verification.* The following run's exchange succeeded. A successful exchange is recognizable by an `access_token` with the prefix `sk-ant-oat01-` and an `expires_in` field giving the lifetime in seconds.